**Do I have to build the runtime for my agent myself?**

*We tested a single request and a workflow, both fell short, and we've settled on an agent where Claude picks its own steps. I was assuming we now need to write and host everything that runs the agent and its tools. Is that still on us?*

It doesn't have to be. On Claude Platform, managed agents give you a managed environment that runs both the agent and its tools, so that part isn't something you need to build.

Managed agents become relevant once you've chosen an agent. The choice itself still rests on the task being open-ended, the result being worth the cost and wait, Claude doing the task well, and wrong steps being recoverable.